fragua-data-usa is the skill included in the Fragua Data USA plugin, which is listed in the Claude marketplace. It answers questions about U.S. real estate markets and demographics, and it does so using the Fragua Data USA connector. According to the skill's description, it is to be used when the user asks about topics such as home prices, price per square foot, supply, listings or comparables.